An accounting startup switches its invoice-reconciliation agent to a sandbox on its own machines and reuses the old session request, which attaches a spreadsheet and a code repository. The call fails with HTTP 400:

```
Environment env_... is a self-hosted environment. `resources` are not supported with self-hosted environments.
```

The wording suggests a total ban, but one exception exists. Self-hosted environments in Claude Managed Agents accept exactly one resource type, `memory_store`, an Anthropic-hosted store copied into the sandbox for the session. The `file` and `github_repository` types are the ones rejected with this message.

To fix the request, remove the `file` and `github_repository` entries. Send pointers to the spreadsheet and repository through `sessions.create(metadata={...})` and have the orchestrator fetch or clone them before dispatch. A `memory_store` resource can stay, except on Claude Platform on AWS and Claude Models on Google Cloud (Anthropic managed), where self-hosted sessions cannot use one.